Avoiding game-thread deadlocks in Unreal Editor is the stated reason that one Claude Code plugin enforces serial execution. Two more safeguards sit alongside it: bulk changes require a save beforehand and another save afterward, and compilation wait guards are enforced. Together these make up the built-in safety rules of Unreal Engine Skills, a plugin in the claude.com marketplace that controls the editor over the Model Context Protocol.